A reload message dated before setup ran doesn't confirm anything when a Docker Compose MCP tunnel install in Claude Enterprise switches to a certificate authority (CA) that setup added. You need one dated after setup ran. Keep rereading the proxy's log from the deployment directory, and if no such message has arrived after 2 minutes, recreate both the proxy container and the tunnel client container. The message is `TLS certificate reloaded`, and this command prints the log. On research preview tunnels, this applies from release 3.0.0.

```bash
docker compose logs --since 1h mcp-proxy
```